**`not_evaluated`, `descriptive`, `not_applicable`: do these get a verdict in the daily Security posture check?**

They don't. When you compare stored attestation activities with the Compliance API's Security posture endpoint, skip any response entry whose `status` is `descriptive`, `not_applicable`, or `not_evaluated`. The last one has an extra rule: a run on which a control is `not_evaluated` does not count for that control.

A related case is a stored attestation activity whose control has no entry in the response at all. There is nothing to compare it with, so report the control as not in the response. Never report it as Passed (`passed`).